**TypeScript, Managed Agents: I put `break` in my `switch` when the session terminates, but the stream loop keeps going. What am I missing?**

A bare `break` leaves only the `switch`. Label the loop and use `break loop` to exit it. With the TypeScript SDK for Claude Managed Agents (beta), both opening the stream and sending events are awaited:

```typescript
const stream = await client.beta.sessions.events.stream(session.id);
await client.beta.sessions.events.send(session.id, {
  events: [{ type: "user.message", content: [{ type: "text", text: task }] }],
});
loop: for await (const event of stream) {
  switch (event.type) {
    case "session.status_terminated":
      break loop;
  }
}
```

Here `task` is the request text, and `send` takes the session ID followed by an object holding `events`. When following dynamic workflow runs, also use `break loop` at a `session.status_idle` with `end_turn` and no open run.